# How to find the sample slash command in the Claude Agent SDK cookbook

The `chief_of_staff_agent` example in Anthropic's claude-cookbooks GitHub repository includes a small custom slash command, which in this example is a prompt stored in a Markdown file under a name and a description. These steps lead to that file and explain what it holds.

**1. Get the recipes.** The README of the `claude_agent_sdk` folder, which collects recipes for the Claude Agent SDK, gives these commands for cloning and setting up the project. The last one needs uv installed.

```bash
git clone https://github.com/anthropics/claude-cookbooks.git
cd claude-cookbooks/claude_agent_sdk
uv sync
```

**2. Open the command file.** From `claude_agent_sdk`, the path is `chief_of_staff_agent/.claude/commands/slash-command-test.md`.

**3. Read the prompt.** The command's body is one sentence: "Reverse the following sentence word wise: $ARGUMENTS". Here `$ARGUMENTS` is a placeholder that marks where a sentence goes. The instruction to Claude is to take whatever sentence fills that spot and reverse the order of its words.

**4. Check the settings above the prompt.** The file opens with YAML frontmatter, meaning key-value lines set between `---` markers, and it contains two entries:

```yaml
name: slash-command-test
description: example of how a slash-command works
```

The first entry names the command `slash-command-test`, and the second describes it as an example of how a slash command works. No other keys appear in the frontmatter, so the complete definition of this command consists of a name, a description and a one-line prompt about reversing word order.